`applies_to_all_workspaces` is a read-only Boolean on items of the `anthropic_federation_rules` data source in the Anthropic Terraform provider. When it is true, the federation rule is enabled for every workspace in the organization, and that includes workspaces created after the rule. In that case the rule's `workspace_ids` list is ignored at exchange time, the moment a token is exchanged, although the list may still contain entries.